# Decision guide: pre-approving tools for a skill in the Claude Agent SDK

A skill is a `SKILL.md` file of instructions that Claude follows in a Claude Agent SDK session, and it runs with the tools of that session. Pre-approving a tool lets Claude use it without stopping to ask. The questions below show which route applies.

**Is the skill a project or personal skill?** Project skills live in `.claude/skills/` and personal skills in `~/.claude/skills/`. For these you have two routes:

- Put the approval in the skill file, using its `allowed-tools` frontmatter.
- Put the approval in the query configuration, using `allowedTools` in TypeScript or `allowed_tools` in Python, for example `allowed_tools=["Read", "Grep", "Glob"]`.

**Was the skill synced from claude.ai?** Synced skills are governed by frontmatter rules of their own, so don't assume that the frontmatter route above works the same way for them.

**Does your organization set `allowManagedPermissionRulesOnly` in managed settings?** If it does, neither route takes effect. Claude Code disregards the skill's `allowed-tools` frontmatter and the query option alike.

**Are you trying to keep Claude away from other tools?** Then `allowedTools` is the wrong instrument. It approves the listed tools in advance and does not restrict the tools left off the list. The wider permission flow includes permission modes and the `canUseTool` callback.

**How do you see what happened?** Print the messages that `query()` yields. When Claude invokes a skill, the stream records a Skill tool use, and the calls made while carrying out the skill follow it. With a `security-check` skill that scans a project for vulnerabilities, those are Read calls on the project files.